**Choosing for the agent when several tools would work**

Several libraries can often do the same job, and a line like "You can use pypdf, pdfplumber, PyMuPDF, or pdf2image..." offers too many options at equal weight. A better Agent Skill makes the choice: it says to use pdfplumber for text extraction, then adds one short exception, which is to use pdf2image with pytesseract for scanned PDFs requiring OCR. The alternative stays available but gets only a brief mention. Agent Skills names this guideline "provide defaults, not menus."